The `retry-after` response header sets how long the Anthropic Go SDK pauses before its next attempt at a failed Claude API request, such as a `client.Messages.New()` call. The SDK waits as long as the header says. Otherwise it uses a short exponential backoff, meaning a brief delay that grows from one retry to the next.